A policy manager notices a tracker item with a due date about a year away, tied to an agency's request for information. He asks whether his team must change anything by then.

In the gap-surfacer skill of Anthropic's claude-for-legal regulatory-legal plugin, such an item has `gap_type: "watch"`. That type marks something forward-looking: an ANPR (advance notice of proposed rulemaking), an RFI (request for information) or a proposed rule not yet final. There is no compliance obligation today, and policy work waits for the final rule. Its `due:` value is a revisit date, typically the expected date of the NPRM (notice of proposed rulemaking) or a one-year horizon, and it is not a compliance deadline. No auto-reminder is sent. The item is re-evaluated when an NPRM drops or when the revisit date arrives.